The `CLAUDE.md` file of anthropics/claude-code-playground, Anthropic's GitHub repository of Claude Code setups, skills and demos from its DevRel team, opens with a statement about visibility. It says: "This repository is destined to be public. Treat every file as if it were already published." The instruction is addressed to Claude when it works in the repository, and it covers every file there without exception.